**I've confirmed a security bug in Claude Code Action, the GitHub action that responds to @claude mentions. I assume I should just open a GitHub issue on the repo?**

That isn't the route Anthropic asks for. The security policy (SECURITY.md) of the anthropics/claude-code-action repository says that Anthropic's security program is managed on HackerOne, and it asks that any validated vulnerability in the action's functionality be reported through the HackerOne submission form. The form that the policy links to is at this address:

https://hackerone.com/4f1f16ba-10d3-4d09-9ecc-c721aad90f24/embedded_submissions/new

Note the word "validated": the request covers vulnerabilities that have been confirmed, as yours has.